A developer checking the licensing terms of the Dev Container Feature that installs the Claude Code CLI will find that the MIT License applies. The license covers the project that houses the feature, anthropics/devcontainer-features on GitHub, and the details are kept in a file named LICENSE.